**The auth-review skill**

`auth-review` is a skill in the Descope plugin for Claude that performs a static security review for authentication and authorization vulnerabilities. Its description says to use it when the user invokes the command below, or asks to audit auth, find identity breaches, review access control or hunt for IDOR (insecure direct object reference) flaws.

```
/auth-review
```